**I'm localizing my Claude app into several languages. Can a token be smaller than a word, and will its length be the same everywhere?**

It can be much smaller, and its length will not be constant. Tokens are the smallest individual units of a language model. One token may correspond to a whole word, a subword (a piece of a word), a single character, or even a byte in the case of Unicode. For Claude, how many characters a token represents depends on two things: the model and the language of the text. A ratio observed on English text therefore can't be assumed for your other languages, or for a different Claude model. For exact figures, run token counting on the translated text with the model you plan to use.